# `gen_ai.system_instructions`, `gen_ai.input.messages`, and `gen_ai.output.messages`

These three OpenTelemetry attributes hold the prompt and the response on the Claude API's `anthropic.messages.create` server span, the span for a Messages API request that creates a message. `gen_ai.system_instructions` contains the system prompt. `gen_ai.input.messages` contains the request's messages. `gen_ai.output.messages` contains the response. The span has this text with Full content, the content mode that includes prompts and responses.